Thirty days is the window that matters when a developer's user account has run another organization's commands through Claude Code. A computer with no managed settings normally accepts an organization's commands, but not if a different organization's commands ran in that account in the last 30 days. Acceptance is the condition for the computer to apply the two command-running settings of the Enterprise Admin Console, `hooks` and `statusLine`, which also need Claude Code 2.1.336 or later.